**Rewriting test fixtures for Admin API code on version `2026-10-21`**

Mocked responses recorded under Claude API version `2023-06-01` keep old code passing, even though live Admin API responses on `2026-10-21` have a different shape. Replace the fixtures first, then fix whatever fails.

**1. API key fixtures.** Delete the top-level `workspace_id` from every mocked list, retrieve and update response. The replacement is `scope`, and its values are not a copy of the old ones. You need three cases:

| Key scoped to | `2023-06-01` | `2026-10-21` |
| --- | --- | --- |
| A non-default workspace | `workspace_id` is its ID | `scope.workspace_id` is its ID |
| The default workspace | `workspace_id` is `null` | `scope.workspace_id` is its real ID |
| The organization | `workspace_id` is `null` | `scope` is `{"type": "organization"}`, no `workspace_id` |

**2. The Default Workspace test.** An assertion that `null` means "default" has nothing left to check. Fetch the ID with List Workspaces and `include_default=true`, choosing the workspace named `"Default"`, and test a comparison:

```python
def in_default_workspace(key, default_id):
    return key["scope"].get("workspace_id") == default_id

assert not in_default_workspace({"scope": {"type": "organization"}}, "default-id")
```

**3. Rate-limit fixtures.** Move `group_type` into a nested `group` object as `type`. This covers the organization and workspace rate-limit lists and the response to setting a workspace's rate limits.

**4. Assertions on outgoing requests.** Leave these alone. The API key list endpoint still filters by `workspace_id`, and the rate-limit list endpoints still take `group_type` as a query parameter.